**Q: Quick one: copy-paste markup for legacy notes in an Agent Skill?**

Use two headings, one for what is current and one for what has been retired, and put the retired material in a `<details>` block. The `api.example.com` addresses below are placeholders for your own endpoints.

```markdown
## Current method

Use the v2 API endpoint: `api.example.com/v2/messages`

## Old patterns

<details>
<summary>Legacy v1 API (deprecated 2025-08)</summary>

The v1 API used: `api.example.com/v1/messages`

This endpoint is no longer supported.
</details>
```

The summary line labels the v1 API and records when it was deprecated. Inside the block, the old endpoint is described in the past tense and marked as unsupported. Claude gets the history without it cluttering the v2 instruction.